`each_message` in Ruby, `foreach` in PHP and the enhanced `for` loop in Java are the ways to step through a tool runner, the beta Claude API SDK helper that yields Claude's messages. On every pass the runner checks whether Claude requested a tool, runs it, sends the result back and produces the next message. In Java the object being iterated is a `BetaToolRunner`.

```java
for (BetaMessage message : runner) {
    IO.println(message);
}
```

```php
foreach ($runner as $message) {
    // inspect $message->content
}
```

```ruby
runner.each_message do |message|
  # inspect message.content
end
```